**Q: Brand new to Claude Managed Agents. Can I skip ahead and open a session directly, passing my model and prompt as I go?**

You need an agent first. In Managed Agents, the agent is a persisted, versioned configuration object that holds things like the model, system prompt and tools. A session is a stateful interaction with that agent, and it cannot be started without one. Every flow therefore begins with `POST /v1/agents`. You create the agent once, keep the ID that identifies it, and reference that ID each time you start a session. A session can override `model`, `system` or `tools` for itself only, but it still has to point at a pre-created agent by ID.